Two deadlines worry the engineer at a video streaming service. A ticket router calls the Claude API to label incoming bug reports and gives up after three seconds. Separately, a subtitle translation run has to be done before a 6 a.m. release. The engineer tracks average seconds per request for both.

The defaults in `/claude-api latency-optimize` treat these workloads differently. The router is a machine caller with a deadline, so the usual measure is the whole call at a high percentile, such as p90 or p99, compared against the three seconds. The slow calls are the ones that miss it. A p99 needs many tasks to measure reliably.

The subtitle run is a job with a finish time. Its usual measure is the wall-clock time of the entire job at the concurrency used in production, so the engineer times the full run with as many parallel requests as production sends.